**Q: Federated actors in the Compliance API feed: which field gives me the cloud account on AWS, Azure and GCP?**

Each cloud has its own field. A `federated_actor` in `GET /v1/compliance/activities` is an external identity asserted by a trusted provider, and the cloud variants of its `provider` object identify the account that your organization is bound to:

| Provider `type` | Asserting party | Fields |
|---|---|---|
| `aws` | AWS account | `account_id`, `signed_principal` |
| `azure` | Azure subscription | `subscription_id` |
| `gcp` | GCP project | `project_number` |

All four fields are strings. The AWS variant is the one with a second field: `signed_principal` holds the AWS-signed ARN of the IAM principal that requested the token. Branch on the provider's `type` first and then read the matching field.